# CLAUDE.md Compared with memory/ in the Productivity Plugin

Two storage locations underpin the memory-management skill of Anthropic's productivity plugin, found in the anthropics/knowledge-work-plugins repository on GitHub. `CLAUDE.md` is the hot cache that Claude checks first. The `memory/` directory is full storage. They differ in size, in completeness and in how they treat old information.

| Type of item | `CLAUDE.md` | `memory/` |
|---|---|---|
| Person | Top ~30 frequent contacts | `glossary.md` and `people/{name}.md` |
| Acronym or term | ~30 most common | Complete list in `glossary.md` |
| Project | Active projects only | `glossary.md` and `projects/{name}.md` |
| Nickname | In Key People if the person is in the top 30 | All nicknames in `glossary.md` |
| Company context | Quick reference only | `context/company.md` |
| Preferences | All of them | Nothing |
| Historical or stale items | Removed | Kept |

Size is the first contrast. `CLAUDE.md` stays under roughly 100 lines, a limit the skill labels the "hot 30" rule, so it carries a selection of people, terms and projects. The glossary in `memory/` lists every one of them.

Preferences reverse the usual pattern. For most item types the complete record sits in `memory/`, but a user's preferences are held entirely in the Preferences section of `CLAUDE.md` and have no counterpart in the directory.

Company context follows the ordinary split. The full account belongs in `memory/context/company.md`, and the hot cache carries just a quick reference.

The last row concerns retention. Information that has gone stale or become historical is taken out of `CLAUDE.md`, yet it is not deleted, because `memory/` keeps it.